**Q: I saw something called diligence-issue-extraction in Anthropic's legal plugins. What is it, and how do I run it?**

It is a skill in the corporate-legal plugin, which lives in Anthropic's claude-for-legal repository on GitHub. The skill reads documents from a virtual data room (VDR), the document collection reviewed during deal diligence. It extracts issues according to your house diligence categories and materiality thresholds, and it writes the findings in your house memo format.

You invoke it as `/diligence-issue-extraction`, and its argument is a VDR folder path or a category name:

```
/diligence-issue-extraction [VDR folder path or category name]
```

As with every output of the corporate-legal plugin, the findings are drafts for attorney review, not legal conclusions.